**Q: As an admin, can I shut off Claude's legacy memory for everyone in my organization at once?**

Yes, if you're an Owner or Primary Owner on a Team or Enterprise plan that uses Claude's legacy memory experience. The organization-wide "Generate memory from chat history" toggle is in Organization settings > Capabilities. It's enabled by default, and while it's enabled, individual users manage their own memory settings.

Once you disable it, Claude stops using and generating memory for all users, and they can't turn it back on for themselves. The toggle doesn't apply to Claude products that have their own memory, like Claude Tag and Claude Science. Disabling it also doesn't delete existing memory synthesis data.